A mobile developer copies a task description from the team's tracker, pastes it into a chat window, adds the acceptance criteria by hand and then explains the background again. He wants to stop ferrying information between windows.

Ramp's engineers remove that step with what Anthropic's customer story calls ticket-to-code automation. At Ramp, a financial operations platform, engineers connect their project management systems directly to Claude Code. Claude Code then pulls the ticket's context, understands the requirements and implements the solution, without manual information transfers. The key change is the direct link: because Claude Code reads the ticket from the project management system itself, the engineer no longer copies requirements from one place to another before work can begin.